**`ant` command for a `wag` credential: is `--beta self-hosted-2026-12-01` enough? I figured it adds to the default.**

It doesn't add. The `--beta` flag replaces the default beta, so list both values. This command creates the vault credential for a workload authorization grant (beta), which lets a self-hosted Claude Managed Agents server get an OAuth token for each agent:

```bash
ant beta:vaults:credentials create \
  --vault-id vlt_011CZkZDLs7fYzm3hXhGLUvx \
  --display-name Tickets \
  --beta managed-agents-2026-04-01,self-hosted-2026-12-01 \
  --auth '{type: wag, mcp_server_url: "https://mcp.example.com/tickets", scope: "tickets:read"}'
```

Keep the `auth` value in the `--auth` flag, too. Some `ant` releases drop `scope` when it arrives on standard input, and they report no error when that happens.